**Selecting an MCP tunnel for Claude Managed Agents in the Console**

The Sessions page (`platform.claude.com/sessions`) of the Claude Console is where an MCP tunnel (research preview) gets attached to Claude Managed Agents.

1. Create a session and select **Create new agent**.
2. Under **MCP servers**, click **MCP server** and open the dropdown. Tunnels in the session's workspace with at least one active certificate are listed first, above the public connector catalog.
3. Select the tunnel, then enter the **Subdomain** your proxy routes to a specific Model Context Protocol (MCP) server and the **Path** that server expects.

The **Resolves to** line displays the exact URL.